A running-coach app's developer notices that training-plan files appear on his server while an athlete is chatting and disappear afterward. Alarmed, he starts writing a cron job to back up the folder before it empties.

The files he sees are only a working copy. In Claude Managed Agents (beta), Anthropic hosts memory stores, which hold files that sessions can attach, and it hosts their version history too. When a session attaches a store, the self-hosted worker keeps a local copy under `/mnt/memory/` in the sandbox for as long as it serves that session and syncs changes back to the store. On finishing with the session, the worker deletes the copy.

So the disappearance is normal behavior. The exception runs the other way: a worker that exits without running its teardown leaves the copy in place.